**Q: Just want IDs from an `ant` list command, one per line. Pipe through `jq` and `head`?**

Neither is needed. In the Anthropic CLI, adding `--transform id -r` to a list endpoint emits one bare ID per line, which is ready to feed into `xargs`. To bound the result set, pass `--max-items N` and skip `head`.

This example uses the beta command that lists Claude Managed Agents agents:

```sh
ant beta:agents list --transform id -r --max-items 1
```

Don't reach for `--limit` as the cap. List endpoints in `ant` paginate automatically, and `--limit` only sets the server page size. `--max-items` is the flag that caps the total number of results.